**Q: Vercel in Claude Tag: is that an MCP server, or the same thing as the connectors a member adds in claude.ai?**

Neither. The Claude Tag Vercel connector calls Vercel's HTTP API. It is not an MCP server, and it is not a member's personal claude.ai connector. An admin adds it under Organization settings > Claude Tag > Claude's connectors, enters a Vercel access token that serves as Claude's own credential, and the allowed website is preset to `api.vercel.com`. Claude still needs to know how to call that API, so pair the connector with the Vercel plugin from Anthropic's plugin marketplace, which you add on the Skills and plugins tab.